A 400 error greets a translation agency's developer after she adds the `computer_toolset_20260801` toolset, which gives Claude screenshot, mouse and keyboard control, to a subtitle assistant. The request still carries a header added long ago for the agency's own `save_subtitles` tool:

```
anthropic-beta: fine-grained-tool-streaming-2025-05-14
```

A request that sends this beta header together with the toolset returns a 400 error. The replacement is a per-tool field. She removes the header and sets the following on each user-defined tool that needs fine-grained tool streaming, here `save_subtitles`:

```json
"eager_input_streaming": true
```

Deleting the header alone clears the error but has a side effect that is easy to miss. Without the field, fine-grained streaming turns off and no error reports it. She should go through all her user-defined tools and add the field to every one that relied on the header.